Unpaid Intern is a plugin listed on the Claude marketplace, at claude.com/marketplace/plugins/unpaid-intern. Its listing describes it as "a free second brain for work." The phrase refers to a workspace of plain files, owned by the user, in which projects, decisions, follow-ups and meeting notes are kept. The listing page offers an "Add to Claude" link.